Whichever inspection choice you make for MCP tunnels in Claude Enterprise, exempting the tunnel client or inspecting every connection, two settings stay the same. The `Authorization` header must not be logged, and requests from the setup component to `api.anthropic.com` must keep their `anthropic-beta` header unaltered. Ask your network team for these settings on any forward proxy that intercepts TLS.